A data analyst supporting several trial teams wants to pull intervention details and research findings into a script, without picking through prose. The teams draft with the clinical-trial-protocol-skill from the anthropics/life-sciences repository, and he asks which of its outputs a program can read easily.

The skill saves its data as waypoints, files kept in a `waypoints/` directory. Steps 0 and 1 write theirs as JSON: structured data meant for programmatic access, small at 1-15KB, and easy to parse and reference. Step 0 collects the device or drug information, and Step 1 researches similar protocols. The files he wants are:

```
waypoints/intervention_metadata.json
waypoints/01_clinical_research_summary.json
```

The first holds intervention info, status and initial context. The second holds similar trials, FDA guidance and recommendations.